From 10:45 to 11:15 Japan Standard Time (JST), the Builder stage slot on the Code w/ Claude 2026 Tokyo agenda went to Siyuan Yan (Matt) of Kyushu University. His subject was custom software for getting past a language barrier in a relationship, and the half-hour talk carried the title "Code for loved ones: Building customized software to bypass language barriers with my girlfriend."